A nightly job at a publishing house loops over Plugin IDs and records who each Plugin is meant for. It runs cleanly until it reaches a Plugin that an editor owns personally, where it stops with a 404. Priya, the developer on call, checks the ID twice and finds no typo.

The cause is ownership. The Plugins API endpoint her job calls, `GET /v1/organizations/plugins/{plugin_id}/installation_settings`, lists installation settings, which say which members an organization-owned Plugin is for. A member-owned Plugin has shares instead of installation settings, so this path returns 404 for one.

Priya can send only organization-owned Plugins to this endpoint, or have the job expect a 404 for a member-owned Plugin and carry on. The Plugins API is available to Claude Enterprise organizations only, such as hers.